A parent-level `read:analytics` key is the credential for reporting usage and cost across a parent organization. It's available only with Centralized Management, and the parent needs at least one organization on the Claude Enterprise plan. A parent organization owner or admin creates it on the API keys page of admin.claude.com (https://admin.claude.com/api-keys, under **Identity and access**) by clicking **Create key**, naming the key, and selecting the `read:analytics` scope.